No pages and no search results at all, from web tools that are switched on, is the expected outcome of one environment setup in Claude Managed Agents. It occurs when networking is `limited` and the environment names no permitted hosts. To get content back from `web_fetch` or `web_search` there, add the needed sites to the environment's host list, bearing in mind that each added host is also opened to the sandbox. That list is `allowed_hosts`.